**Decision guide: when an EFS platform on Google Cloud needs its Anthropic account team**

Platforms offering Enterprise Frontier Safeguards (EFS, beta) to end customers on Claude Models on Google Cloud (Google managed) do most work themselves. These situations involve the Anthropic account team.

| Situation | Action |
| --- | --- |
| The project is missing under **Google Cloud projects** in the Verification Portal (**Programs**, **Enterprise Frontier Safeguards**) | Ask the team. |
| The project is turned on in the portal | Ask the team to have Google enroll it in EFS. |
| An end customer isn't on Anthropic's eligibility list | Ask the team. |
| A bucket becomes unavailable | Restore access and tell the team right away. |

**Enrollment depends on the team's confirmation.** Only once it arrives do you turn on the `aiplatform.googleapis.com` service and enable your models in Model Garden, followed by a 15-minute wait before any request.

**The bucket case is urgent.** EFS records that can't be written to the bucket within 72 hours are lost.

**A listed end customer you can register yourself.** For a new end customer who uses your product and bucket and matches the downloaded list, this Python SDK call creates a user profile and marks it eligible, using the list's `elst_` ID and your default workspace's ID:

```python
profile = client.beta.user_profiles.create(
    name="Example Co",
    policy_attestations={
        "efs_edc_20261119": {
            "type": "list",
            "eligibility_list_id": "elst_011CZkZEw1jJdr7oATSiWoB2",
        },
    },
    workspace_id="wrkspc_01JwQvzr7rXLA5AGx3HKfFUJ",
    betas=["platform-efs-attestation-2026-11-05"],
)
```

Here `client` is `anthropic.Anthropic()`.